**My event handler looks up the run by `workflow_run_id` and crashed on a `workflow_run.error` where that field was null. Is the event malformed?**

It's valid, and `error.type` explains it. In Claude Managed Agents (beta), a `workflow_run.error` with `error.type: "max_workflow_runs_error"` and `workflow_run_id: null` reports that the agent tried to start a dynamic workflow run while the session was already at its open-run limit, which is 10 by default and counts idle runs. The server refused the start, so no run was created and there is no ID to report. The agent learns of it as well, since its tool call gets an error.

Make the handler accept a null ID and record the event against the session. The limit is server-set and can't be configured.